Keeping control over what an agent searches for and which URLs it requests changes how web access should be provided on self-hosted Claude Managed Agents. The `web_search` and `web_fetch` tools hand each search and fetch to the inference provider. Where queries and URLs must stay in your hands, skip those two tools and connect agents to the web through an MCP server of your own.